**Is there an Anthropic skill for making generative art with code?**

Yes. Anthropic's `anthropics/skills` GitHub repository includes a skill named `algorithmic-art`, defined in `skills/algorithmic-art/SKILL.md`. A skill is a folder of instructions, scripts and resources that Claude loads dynamically for specialized tasks. This one is for creating algorithmic art with p5.js, using seeded randomness and interactive parameter exploration. Its frontmatter description says when it applies:

```
name: algorithmic-art
description: Creating algorithmic art using p5.js with seeded randomness and interactive parameter exploration. Use this when users request creating art using code, generative art, algorithmic art, flow fields, or particle systems. Create original algorithmic art rather than copying existing artists' work to avoid copyright violations.
```

A request for a flow field or a particle system therefore falls within its stated scope.